**What should I type into Claude Cowork to get a renewal risk audit? "Tell me which accounts might churn" feels too vague.**

Spell out the inputs, the reasoning, and the format:

```
Audit my Q3 renewal book. For every account renewing in the next 90 days, score renewal risk red/yellow/green based on product-usage trend, recent sentiment, and open exec commitments. Explain the signal that drove each score, and publish it as an artifact I can share with leadership.
```

Usage trend, sentiment, and open commitments are the inputs that predict churn, and naming them keeps each score explainable. Asking for the signal means every red account comes with why it is at risk, which you can act on. The artifact gives leadership one link.